**Controlling which editor group Claude tabs and files use**

Files opened while a Claude Code tab has focus land in a different VS Code editor group, because the extension locks the groups it starts for Claude's tabs. That default comes from `claudeCode.lockEditorGroups`, available since v2.1.274, and disabling it doesn't unlock existing groups. A separate wish is having a session from the sessions list open in the currently active group. When no group holds Claude tabs, that placement is available on v2.1.335 or later by enabling the off-by-default `claudeCode.openSessionsInActiveGroup`.